**`which typescript-language-server` as a Claude Code check**

`which typescript-language-server` is an example of confirming that a language server binary is on your `PATH`.

```shell
which typescript-language-server
```

It's the middle step in fixing a language server that doesn't start for a Claude Code code intelligence plugin. Install the binary first, then run the check in the terminal you start `claude` from, because that terminal's `PATH` is the one that counts. Finish by starting a new session.